# Questions and Answers: Identifiers, State and Cleanup in Zoom Contact Center iOS Apps

These answers draw on the Contact Center iOS preflight runbook in the partner-built Zoom plugin for Claude, part of Anthropic's anthropics/knowledge-work-plugins repository.

**How do `entryId`, `apiKey` and `engagementId` differ?**
The first two appear among the required credentials. An `entryId` serves chat, video and ZVA entry points, while an `apiKey` serves scheduled callback and campaign/tag use cases. The `engagementId` has another job: it is the key by which the app should track state.

**Are other credentials ever involved?**
Yes, under one condition. If in-client app behavior is needed, the runbook says to verify the Zoom App credentials and the required scopes.

**Can an app assume that there is only one engagement?**
The runbook says not to assume a single engagement forever. Service and channel state should stay isolated per active engagement, and a context-switch event should be handled without losing draft or chat workflow state.

**What belongs in cleanup?**
The channel session should be ended and service resources released cleanly. An iOS integration should also forward app lifecycle callbacks.

**Where do these checks fall in the runbook?**
The checklist begins with the integration surface. Credentials come second, lifecycle order third, event and state handling fourth, and cleanup and upgrade posture fifth. Quick probes follow, then a fast decision tree, and the runbook closes with source checkpoints that point to the official docs and to raw docs in the repo.